Queue-time alerts are possible in a Claude Code self-hosted environment (public beta, Team and Enterprise plans) even without the optional autoscaling orchestrator. Each runner on v2.1.346 or later, meaning each process running cloud sessions on your machines, reports how many seconds a session sat in the environment's queue until a poll assigned it. Only assigned sessions contribute samples, so one that remains in the queue isn't reflected yet. The Prometheus histogram holding these waits is `claude_code_self_hosted_runner_session_queue_wait_seconds`.